**Q: Our gateway handles authentication upstream, so my app shouldn't send a Google token at all. Which env var turns auth off in `@anthropic-ai/google-cloud-sdk`?**

No environment variable does that. The setting is `skipAuth`, and you pass it as a constructor option on the `AnthropicGoogleCloud` TypeScript client. It skips the Google bearer token, for cases where a gateway or proxy authenticates upstream on your behalf:

```ts
import { AnthropicGoogleCloud } from '@anthropic-ai/google-cloud-sdk';

const client = new AnthropicGoogleCloud({
  baseURL: 'https://my-proxy.example.com',
  skipAuth: true,
});
```

Put your gateway's address in `baseURL`. Because the base URL is explicit here, the client needs no `workspaceId` to reach Claude Models on Google Cloud (Anthropic managed) through the proxy.